**The tl;dv connector for Claude: customer-facing uses compared with team uses**

tl;dv records meetings and takes AI notes on them, and its connector lets Claude answer questions about those meetings. According to the connector's listing, users can ask Claude to pull meeting minutes, extract action items and decisions, draft follow-ups, and search their meeting history by topic, client or speaker. Many of the sample requests in the listing fall into two groups.

The first group concerns sales and customer-facing work.

| Task | Sample request |
|---|---|
| Review sales calls | "What objections came up across our discovery calls this quarter?" |
| Track customer requests | "Which customers asked for SSO in the last 60 days?" |
| Follow a deal end to end | "Summarize every call in the Contoso deal from first touch to now." |
| Write up user interviews | "Pull the themes from this month's customer interviews." |

The second group concerns team, management and recruiting work.

| Task | Sample request |
|---|---|
| Recap a standup or team meeting | "What did the team commit to in Tuesday's standup?" |
| Prep a 1:1 or performance review | "Summarize my 1:1s with Dani over the last quarter." |
| Turn a webinar or training call into notes | "Key points from Thursday's onboarding session." |
| Screen recruiting interviews | "Compare how each candidate answered the design question." |

All four customer-facing samples draw on several calls at once. The team samples are mixed: the standup recap and the onboarding notes each concern a single session, while the 1:1 summary and the candidate comparison span several.